**Q: Two context features show up for Claude Platform, compaction and context editing. Which one do I reach for first?**

Decide by the problem you have. When conversations regularly come close to the context window limit, use server-side compaction. It summarizes earlier parts of the conversation automatically on the server so the exchange can keep going, and it is in beta for Claude 4.6 and later models and Claude Mythos Preview.

Context editing is for more specialized needs and offers additional strategies. Tool result clearing removes old tool results in agentic workflows, and thinking block clearing manages thinking blocks from earlier turns. A long chat that keeps filling up points to compaction, while an agent carrying many stale tool results points to context editing.